Developers who find Claude Code's permission prompts too frequent do not have to give up safety checks to see fewer of them. The `--dangerously-skip-permissions` flag drops the prompts, and tool calls then execute without the user having reviewed them. A different permission mode puts a classifier in front of actions so that they are reviewed before running. That mode is called auto mode, and it suits someone working in a dev container who wants fewer interruptions with checks still active.